# How to set dispatch defaults for Claude Code agent view

Agent view, a research preview, lets you dispatch many background Claude Code sessions from one screen. When you open it from a shell with plain `claude agents`, each dispatched session gets the permission mode that a new `claude` session in its directory would get, and `claude --bg` behaves the same way. Dispatch defaults are flags you pass when opening the view, and they apply to every session you dispatch from it.

**1. Choose mode, model, and effort.** Pass any combination of the flags:

```bash
claude agents --permission-mode plan --model opus --effort high
```

The `--effort` flag takes the same values as the top-level `--effort` flag. That includes `ultracode`, which the dispatch input doesn't accept through `/effort`:

```bash
claude agents --effort ultracode
```

**2. Choose a default subagent.** Add `--agent` to select the subagent that handles prompts which don't name one. This example uses a subagent you defined as `reviewer`:

```bash
claude agents --agent reviewer
```

Without the flag, Claude Code uses the `agent` setting when one is set, and the built-in catch-all `claude` agent otherwise. A prompt that names a subagent, either as `@name` or as its first word, overrides both the flag and the default.

**3. Restrict the sessions if you want to.** On Claude Code v2.1.248 or later, this command starts every dispatched session in restricted mode:

```bash
claude agents --restricted
```

The effect matches launching each session with the top-level `--restricted` flag.